**Getting IRR and MOIC right in an LBO**

Dividing total proceeds by total investment yields MOIC, one of the two return measures in a leveraged buyout model alongside IRR, the internal rate of return. The requirements for the rate depend on the Excel function chosen: `IRR` calls for cash flows that sit in consecutive periods, while `XIRR` requires dates that correspond to the flows. Either way, money invested is entered as negative and proceeds as positive. Anthropic lays out these points in its lbo-model skill, part of the model-builder plugin in the financial-services GitHub repository.